**My deploy pipeline fires a Claude Code cloud scheduled task through its API. Can I pass along the failing log, and if I send JSON, will the task get the fields parsed out?**

You can pass the log, but nothing gets parsed. The `/fire` endpoint of a cloud scheduled task (a research preview feature, formerly called routines) accepts an optional `text` field in the request body for context specific to that run, such as a failing log or an alert body. The task receives it alongside its saved prompt.

```json
{"text": "Sentry alert SEN-4521 fired in prod. Stack trace attached."}
```

The value is freeform. Put JSON or any other structured payload inside `text`, and the task sees one literal string. The text is labeled as untrusted data on arrival, so the saved prompt has to reference it for the task to act on it.